Yusuf has opened an empty file and is about to write, by hand, all the sign-in endpoints and token checks for his nonprofit's Express-based MCP server. A volunteer asks whether something ready-made already exists.

It does. The auth reference of the `build-mcp-server` skill in Anthropic's mcp-server-dev plugin advises against hand-rolling and says that anyone wiring auth from scratch should first check the helpers in `@modelcontextprotocol/sdk/server/auth`. The module ships three.

`mcpAuthRouter()` is an Express router for the full OAuth authorization server surface: metadata, authorize and token. `bearerAuth` is middleware that validates bearer tokens against a verifier that the developer supplies. `proxyProvider` forwards auth to an upstream identity provider (IdP).

Yusuf can look at `mcpAuthRouter()` for the endpoints and `bearerAuth` for the token checks. If the nonprofit already has an identity provider, `proxyProvider` is the helper that forwards auth to it.